A summary is all your code sees of a longer note that Claude Sonnet 5.5 writes between tool calls when running with `between_tools`, yet sending the block back untouched in the assistant turn restores the whole note to the model. Such a progress update may even be the first item in a response. With adaptive thinking, the first item may be a block left empty by the default `display: "omitted"`. Both cases call for reading content by block type, since both are `thinking` blocks.